**Reviewer feedback is visible to Claude, pictures are not**

A request to go through the feedback colleagues left on a draft is one Claude can handle, since both comments and suggested edits are visible to it. A request to describe a screenshot or photo placed in that same draft is not, because embedded images stay out of Claude's view. These are the limits of Claude's access to Google Docs through its Google Workspace connectors.